During a hackathon, a student's chat bot waits for the agent to finish before it responds to the incoming request, and the same question keeps being delivered again. She wants to know what causes the repeats.

Slack retries any event that doesn't receive a 2xx response within 3 seconds. A bridge to Claude Managed Agents therefore must return before the agent's session finishes. The Slack quickstart in Anthropic's claude-quickstarts repository (`managed-agents/slack`) handles an incoming event in this order:

1. Verify the signature.
2. Dedupe on `event_id`, so a repeated delivery is recognized.
3. Fire `kickoffAgentSession()`, which starts the session, without awaiting it.
4. Return 204 immediately.

The reply reaches the thread afterward, once Anthropic's idle webhook tells the bridge that the session has stopped working.